**Zoom Client View opens in gallery layout unless I change it, right? And what are the choices?**

Gallery is not the default. In Client View, the full-page interface of the Zoom Meeting SDK for Web, the `defaultView` option of `ZoomMtg.init()` defaults to `'speaker'`. It is a string that accepts `'gallery'`, `'speaker'` or `'multiSpeaker'`, so gallery has to be requested explicitly. A second string option, `sharingMode`, accepts `'both'` or `'fit'` and defaults to `'both'`. This call changes each of them from its default:

```javascript
ZoomMtg.init({
  leaveUrl: '/meeting-ended',
  defaultView: 'gallery',
  sharingMode: 'fit'
});
```

These values come from the Client View skill in the partner-built Zoom plugin in anthropics/knowledge-work-plugins.